A Business Associate Agreement (BAA) with Anthropic does not cover Enterprise Frontier Safeguards (EFS), and EFS is not a HIPAA-eligible service. For that reason, protected health information (PHI) must never be sent to a Claude Platform workspace that uses EFS. The rule makes no exception for companies that offer EFS to their customers: PHI sent on a customer's behalf is excluded in the same way.